After three years of selling payroll setup services, Gordon has noticed that his smallest clients sign up eagerly and then leave. A new prospect with seven staff matches his industry and his area, and he wonders whether it should rank high anyway.

The lead-finder skill in Anthropic's Small Business plugin has a rule for this case. A customer profile can carry a counter-pattern, a trait of companies that turn out badly. The example in the skill's scoring guide is "under 10 employees churns." When the profile has a counter-pattern, any company matching it has its fit score capped at 4, regardless of everything else.

Fit runs from 0 to 10 and makes up 40% of a lead's score. If Gordon's profile records that counter-pattern, the seven-person company cannot score above 4 on fit, the top of the "adjacent" band, however well it matches his other criteria.